**Where should Claude draw the line on input checks? Claude Opus 4.6 re-validates data my web framework has already guaranteed.**

Draw it at system boundaries, meaning user input and external APIs. Claude Opus 4.5 and Claude Opus 4.6 tend to overengineer, and Anthropic's sample prompt for minimizing that includes a defensive coding rule you can paste:

```text
- Defensive coding: Don't add error handling, fallbacks, or validation for scenarios
that can't happen. Trust internal code and framework guarantees. Only validate at system
boundaries (user input, external APIs).
```

Re-checking what your framework guarantees is what the second sentence rules out. The rule does not remove validation altogether. A form field typed in by a user or a response from an external API still gets validated, while values passed between your own internal functions are trusted.